Each `mcp_servers` entry in a Claude API request defines one connection for the MCP connector (beta `mcp-client-2025-11-20`), the feature that lets Claude call tools on remote MCP servers. An entry has `"type": "url"`, the server's `url`, a `name`, and an optional `authorization_token`. Keep the `name` short and limited to ASCII letters, digits, hyphens and underscores, because other names can return a 400 on Claude Opus 5.6 and Claude Sonnet 5.6.

```json
[{"type": "url", "url": "<server URL>", "name": "<server-name>", "authorization_token": "<optional>"}]
```